Check where a refusal's token came from before adjusting how hard the fallback model works on a Claude fallback credit retry (beta). A token from a message thread rules the adjustment out, and so does a retry that must omit `output_config.task_budget` or `thinking`. In other cases, Microsoft Foundry, the Claude API and Claude Platform on AWS accept a retry that adds, drops or alters the top-level `output_config.effort`.